Keeping one matter's files apart from another's is optional in Anthropic's corporate-legal plugin, and in-house users have it switched off by default, so skills rely on practice-level context. Once `## Matter workspaces` is enabled in the practice-level CLAUDE.md, context comes from the active matter's `matter.md`, outputs go to `~/.claude/plugins/config/claude-for-legal/corporate-legal/matters/<matter-slug>/`, and other matters' files stay off limits unless `Cross-matter context` is `on`. With no active matter, the user is asked to say `practice-level` or to run:

```
/corporate-legal:matter-workspace switch <slug>
```

These rules are written into the closing-checklist skill in the claude-for-legal repository.